**Do I get an ID back that I use to fetch the summary later, once Claude has auto-compacted a long chat?**

You don't need a separate fetch to get the result. With threshold compaction, the beta Messages API feature that summarizes older context when input tokens reach your trigger, the server-side compaction result is returned in the API response itself. The summarizing happens on the server partway through an ordinary request, and the result is round-tripped statelessly through the response. This stateless round trip is the detail given with the feature's zero data retention eligibility, which carries restrictions for Covered Models.